**One reporting interval for both HTTP and stdio**

An MCP tool might be reached by Claude Code at a URL over HTTP or on the user's own computer over stdio. By default, Claude Code tolerates five minutes of silence in the first case and 30 minutes in the second, a limit called the idle timeout. Designing for the stricter number covers both. A report about once a minute, for example, leaves plenty of margin. The resulting guideline is to space progress updates well under five minutes apart.